The answer to a customer's warranty question is already on screen, yet a support-tools developer sees two helper agents still making API calls in the background. When the lead agent crashes, the helpers keep going too.

In the Claude Cookbook notebook "Multi-agent teams under latency pressure and budgets" (Python, Messages API, September 18, 2026), `run_team` cleans up in a `finally` block wrapped around the lead's run:

```python
finally:  # the answer is in; helpers still running are no longer needed
    for t in [progress, *helpers.values()]:
        t.cancel()
    await asyncio.gather(progress, *helpers.values(), return_exceptions=True)
```

Here `progress` is the task that prints periodic status lines, and `helpers` maps helper names to their asyncio tasks. Because it is a `finally` block, it runs whether the lead answers or fails. All those tasks are cancelled and then awaited with `return_exceptions=True` before `run_team` moves on.